Running agents on managed infrastructure while keeping access to Claude inside a cloud provider is possible on three platforms. Both AWS offerings qualify, the partner-operated Amazon Bedrock and the Anthropic-operated Claude Platform on AWS. On Google Cloud, the platform that qualifies is Claude Models on Google Cloud (Anthropic managed). Together with the first-party Claude API, these are the routes through which Claude Managed Agents is available.